**Each message my users type is about the same length, so why would a Claude API conversation ever run out of room?**

The input grows on every turn even when new messages don't. A turn has two phases. The input phase contains all previous conversation history plus the current user message. The output phase generates a response, which then becomes part of the next turn's input. Previous turns are preserved completely, so turn 20 carries the 19 earlier exchanges along with the new message. That accumulation continues until the conversation approaches the context window limit, which is up to 1M tokens depending on the model. Reaching the limit can cut off a turn's output.